A real-estate app developer logged in to the Anthropic CLI (`ant`) last week, yet her Claude API commands run under a different credential. Her shell has collected many settings, and she can't tell which one counts.

`ant` checks credential sources in a fixed order, and the first match wins:

1. `ANTHROPIC_API_KEY` or `--api-key-stdin`
2. `ANTHROPIC_AUTH_TOKEN` or `--auth-token-stdin`
3. The profile named by `--profile` or `ANTHROPIC_PROFILE`
4. Workload Identity Federation environment variables
5. Claude Models on Google Cloud (Anthropic managed) settings
6. Claude Platform on AWS settings
7. Microsoft Foundry settings (`ant` 2.6.0 or later)
8. Amazon Bedrock settings (`ant` 2.15.0 or later)
9. The active or default profile on disk

Her stored login profile comes last, so a forgotten `ANTHROPIC_API_KEY` beats it. She can unset the variable or, from `ant` 2.17.0, pass `--profile <name>`, which makes the request ignore it.